**Q: I administer our Claude API organization and keep a hand-maintained spreadsheet of each workspace's rate limits. Can a script fetch them?**

Yes. The Rate Limits API, released April 24, 2026, lets administrators query configured rate limits programmatically. It covers both levels you would want in that spreadsheet: the limits configured for the organization and those configured for its workspaces.

Its purpose is lookup, so a script can pull the configured values whenever you need them and replace the manual copying. The API is meant for administrators, which matches your role.